**Troubleshooting: a Claude Enterprise custom role grants something I never turned on**

Some capabilities in Enterprise plan custom roles start out enabled. Find your symptom below, then edit the role in Organization settings > Roles.

*Members of an older role can chat.* Chat is on by default in every custom role, even one created before Chat existed as a capability. Toggle it off while editing the role to restrict it.

*Developers can run Claude Code in the cloud or control it from a phone.* Roles that already granted Claude Code have Claude Code cloud sessions and Claude Code remote control turned on so that access stays the same. Both switches are under Claude Code on the role's Capabilities tab.

*Members have Computer access or Routines.* When either is on for your organization, it is also on in any custom role that includes Chat, Claude Code, Cowork, Chat and Cowork unified, or Claude in Chrome. Roles set to "All capabilities" or "All generally available" include both automatically. Turn them off under Remote sessions on the Capabilities tab.

*Computer access is off, but Claude Desktop sessions and remote control still work.* This is expected. Computer access governs reaching a member's own files, apps, and browser from scheduled tasks, Claude on the web, or Claude Mobile, plus chats in the new unified Claude experience that connect to the computer. Sessions run from Claude Desktop on that computer aren't affected, and Claude Code remote control is a separate capability.